Does an internal Model Context Protocol (MCP) server stay invisible to Anthropic when a Claude Managed Agents (beta) agent uses its tools? The server's endpoint can stay closed to the outside, but some data still crosses over. With an order lookup tool, for example, the declared definition, the order ID sent as input, and whatever the worker posts as the result all go to Anthropic. This split between a closed endpoint and shared call data describes wrapping an MCP server as custom tools, served by a self-hosted sandbox worker.